**We're comparing Claude Sonnet 5 and Claude Opus 5 for a desktop agent. Is the fixed token cost of the computer toolset identical on both?**

Close, but not identical. With its default member tools (such as `screenshot`, `left_click`, and `zoom`), this entry adds about 4,590 input tokens on Claude Sonnet 5 and about 4,520 on Claude Opus 5 and every other supported model:

```json
{"type": "computer_toolset_20260801"}
```

For rough budgeting, count on about 4,500 input tokens per request. Those tokens pay for two things: the definitions of the member tools and the tool use system prompt. Billing follows standard tool use pricing. Screenshots and other tool results returned to Claude consume tokens on top of this overhead.